Feeding one `ant` CLI command's list output into a follow-up command takes two steps: capture a result in a shell variable, then use the variable as an argument. Suppose you want the versions of the first Claude Managed Agents agent in the list. `--transform id --raw-output` yields bare IDs, one per line, and `head -1` keeps the first of them:

```bash
FIRST_AGENT=$(ant beta:agents list --transform id --raw-output | head -1)
```

That value then goes to `ant beta:agents:versions list`:

```bash
ant beta:agents:versions list --agent-id "$FIRST_AGENT" --format jsonl
```